**Two database URLs in my server values file. Which one wins for the backup?** *Kubernetes, self-hosted Claude Managed Agents. I see `database.url` and `migrate.database.url`, and I figured the shorter one is the main one.*

For the pre-upgrade backup it's the other way around. Use `migrate.database.url` when it's set in the server values file (`cma-server-values.yaml`), and fall back to `database.url` only when it isn't.

Edit the string in two ways before passing it to `pg_dump -d`. Strip out any password, because the command prompts you for it. On a default install, the password is in the `cma-server-db` Secret. Then change any certificate path so that it points at a copy of the certificate on the machine where you run the backup.